Collecting a hash for every file in a Claude Managed Agents memory store (public beta) means skipping the entries that have none. A hierarchical listing mixes real files, which expose `path`, `content_size_bytes` and `content_sha256`, with directory-like nodes that carry a `path` and nothing more. Files are `Memory` entries marked `"memory"`; the nodes are `MemoryPrefix` entries marked `"memory_prefix"`. This Python snippet tells them apart by the `type` field:

```python
hashes = {
    m.path: m.content_sha256
    for m in client.beta.memory_stores.memories.list(store.id, path_prefix="/")
    if m.type == "memory"
}
```